A graduate student named Tomás spent a week trying out prompts for tagging historical newspaper clippings. He now has an old trial job that he no longer wants, and he is looking for the call that removes it.

His trial job is a Message Batch, the Claude API's name for a batch of Message creation requests. The Delete a Message Batch endpoint deletes one:

```
DELETE /v1/messages/batches/{message_batch_id}
```

Tomás puts the identifier of the unwanted batch in place of `{message_batch_id}`. The HTTP method decides what happens at this path. `GET /v1/messages/batches/{message_batch_id}` retrieves the batch, while `DELETE` on the same path deletes it. Deletion is also a separate endpoint from cancellation, which uses `POST /v1/messages/batches/{message_batch_id}/cancel` and applies any time before processing ends. For removing the batch itself, Tomás uses the `DELETE` request.